To try Zero Data Retention with its own bucket on one service while other services carry on as before, an eligible organization on Claude Platform has that service send a different Developer API key or workspace ID. The value sent determines the workspace that each request uses. Only the workspace where Enterprise Frontier Safeguards (EFS) has taken effect gets EFS treatment, and within it every request to every model does. Separate workspaces are therefore the mechanism for limiting EFS, which is in beta, to some traffic.